The Python backend of a résumé-review site searches 429 message text for keywords to guess whether it hit its ceiling or merely grew too fast.

On the Claude Messages API, a field answers that. The error type is `rate_limit_error` both for a rate limit and for a ramp limit, which caps how quickly an organization's token usage on a model can grow. A ramp limit response has `error.details.error_code` set to `ramp_limit_exceeded`. With the 429 response's JSON parsed into `body`:

```python
details = body["error"].get("details") or {}
is_ramp = details.get("error_code") == "ramp_limit_exceeded"
```

Keep logging the message as well. For a ramp limit it usually states the current ramp limit, the step (how far usage can rise above the recent peak each minute), and the rate limit.